**Datarails FinanceOS tools for finding, reading and profiling data**

Datarails FinanceOS, the read-only connector between Claude and a company's consolidated financial data, lists several tools for finding and reading data and two for profiling it.

Finding and reading data:

```
list_data_models
list_business_metrics
list_aliased_fields
get_fields_by_id
get_data_by_alias
get_data_by_id
```

Profiling:

```
profile_categorical_fields
profile_numeric_fields
```

The connector's marketplace listing names discovering an organization's defined business metrics and profiling data quality among the tasks it supports.